Easy adoption, fast ingestion of industrial data and queries measured in milliseconds are the three goals that one Claude marketplace listing gives for its product, which it calls a time series historian. That product is Timebase Historian. It appears in the Claude marketplace as a plugin under the same name, and the description of what it was built for comes from the plugin's own listing.